To keep costs lowest when a set of asynchronous Claude requests all begin with the same long document, split the submission in two. First goes a batch with a single request carrying the shared document and a cache block with the one-hour lifetime, which stores the document as a cached prefix. The developer watches that job, because monitoring is how its completion becomes known, and sends all the other requests right after it ends. Hits are still provided only on a best-effort basis. This is the most cost-effective way of using the 1-hour prompt cache with the Message Batches API.